# Design note: choices to settle before adding Sign in with Claude

Sign in with Claude is a Beta Service, so this design may need revisiting as endpoints and parameters change.

**Fixed shape.** Every click on the button triggers five back-end steps. The back end redirects the browser to Claude with a PKCE (Proof Key for Code Exchange) code challenge, then checks `state` and `iss` on the callback. It trades the code and code verifier at `auth.claude.com` for an ID token, validates that token, and creates or links the account. The choices below affect the first step.

**Scopes.** Scopes name what the app asks the user to share. `openid email` covers identity and email address, and the approval page shows them as **Confirm your identity** and **Share your email address**. A product that displays the user's name adds `profile`. With these scopes, the user is not asked for an organization on the approval page.

**Where the sign-in finishes.** If the product includes a desktop, mobile or CLI app that waits for the result, the sign-in must complete on the device running that app. Any other arrangement can leave someone else signed in as the user.

**Variations on the authorization step.**

| Situation | Change |
|---|---|
| The authorization URL's values should stay out of the browser | Send a pushed authorization request, which costs one more request from the back end |
| The app will need a new ID token later | Ask for a refresh token |
| A user who is already logged in to the product is adding Claude as a login | Start from a form, not a link |

A product that offers both new sign-ups and an "add Claude login" setting falls under the third row for the setting.